Last week an inventory clerk said yes to one proposed part number match and no to another. He would like both answers to stick the next time the plant's data is joined. The `data-consolidate` skill in the Claude for Manufacturing plugin treats both as settled.

A normalization rule, which makes two spellings of a key match, shows as **APPROVED** once it is on the approved list, and it is never asked again. A rejected rule leaves its records unmatched and is not re-proposed.

Pending decisions normally lead the reply and the report in a bold decision block. When nothing is pending, Claude is told to say so in one line and lead with the real next action instead.